Every term, a professor who directs a law school clinic loses one group of students and gains another, while the cases carry on. She needs newcomers trained quickly, departing students' cases written up, and a place to see work waiting for her review.

The `legal-clinic` plugin in Anthropic's Claude for Legal addresses both ends of the semester. Student Ramp (`/legal-clinic:ramp`) handles semester onboarding with clinic procedures, a tool walkthrough and practice exercises. Semester Handoff (`/legal-clinic:semester-handoff`) is its mirror: it produces end-of-semester case handoff memos.

For oversight in between, the Supervisor Review Queue (`/legal-clinic:supervisor-review-queue`) is the professor's review queue. It applies when formal review supervision is configured for the clinic. The handoff memos, like all Claude for Legal outputs, are drafts for attorney review.